**Alternative flows from a design that already exists**

A designer who has a design in Sketch and wants to see a new direction for it, or an alternative flow, can ask Claude to help produce one. The Sketch listing on the Claude marketplace groups these tasks under "Expand and iterate on existing designs". It names Sketch's MCP server, running locally on the designer's device, as the means by which Claude does this work.